**Changing email domain, Google Workspace SSO, no SCIM. Is repointing the email attribute in the Claude SAML app enough?**

No, two settings have to change. In the Claude SAML app in the Google Admin console, switch both of these from Primary email to the custom user attribute that holds each person's Claude address:

- the source of the `email` attribute, under Attribute mapping
- Name ID, under Service provider details

Both values need to stay the same for each user when their primary email changes. Keep both settings in place after the move, and fill in the custom attribute for every new user you assign. This approach doesn't work with Google directory sync (SCIM), which always sends the primary email.